**How Claude knows what "Write another sentence" refers to**

"Write another sentence" names no topic, yet Claude can take it as an instruction to extend a definition of quantum computing that it wrote one turn earlier. That works when the original question and Claude's definition arrive in the same request as the follow-up. The Anthropic API keeps no messages between calls, so the link to the earlier exchange comes entirely from the application sending the complete conversation history.